**Same prompt, same tools, yet Claude Fable 5.1 comments far less in some runs than in others. What drives that?**

Check two things: the effort setting and the number of tool calls in a row. Progress updates, the short notes written between tool calls for whoever is watching the agent, become less frequent at higher effort and in long chains of calls. That holds for Claude Fable 5.1 and the other models in the progress updates beta on the Messages API.

A run at higher effort, or one that strings together many calls, can therefore be quieter with no change to the prompt. Fable 5.1 can also skip an update or put a short remark in a text block, so render both kinds. Stating in the system prompt when you want updates is the first remedy.